**Q: Checking before I lay out our letters for the Prior Authorization Review skill: multiple codes come through as comma-separated values, and dates are month first. Is that right?**

Yes on both counts. In letter templates for the Prior Authorization Review skill (anthropics/healthcare), `[CPT_CODES]` is filled with CPT/HCPCS procedure codes separated by commas, and `[ICD10_CODES]` is filled with diagnosis codes separated by commas. Date placeholders use MM/DD/YYYY format, including `[DATE]` for the current date and `[DOB]` for the date of birth. Two more placeholders identify the coverage policy: `[POLICY_ID]` gives its identifier and `[POLICY_TITLE]` gives its title. All six are among the placeholders common to approval, denial and pend letters.